**The `break` guard in the thinking-with-tools loop**

The `break` in the Claude Cookbook's tool-use loop for extended thinking (Claude Sonnet 5.5, Anthropic Python SDK) handles one mismatch: a response whose stop reason is `tool_use` but whose content holds no `tool_use` block, the block type that describes a tool call. The loop filters `response.content` for those blocks. If the filtered list is empty, it prints a message and exits without sending another request.

```python
while response.stop_reason == "tool_use":
    tool_use_blocks = [block for block in response.content if block.type == "tool_use"]
    if tool_use_blocks:
        ...  # run tools and send the follow-up request
    else:
        print("No tool_use block found in response.")
        break
```